An electronics teacher gets a question from a student who likes circuit boards but dreads app programming and sales: can one AI model be used across jobs that different? The teacher wants a real case to point to.

The Code with Claude session "I built an entire music tech company with Claude" offers one. According to its description, a music tech company in Estonia with zero employees used Claude across five areas. Three are programming languages: C++, Swift and Elixir. The fourth is PCB design, meaning the layout of printed circuit boards. The fifth is go-to-market work, the business of bringing products to customers.

The case fits the student's question because the company ships both software and hardware, including a macOS gesture-to-MIDI app and Eurorack synthesiser modules. The teacher can list the five areas in class and credit them to the session description.